To get an organization's Claude Code metrics for September 8, 2025, a client names that UTC date in the request and receives figures aggregated for that day alone. September 9 is not included. The Claude Code Analytics API, called with Admin API credentials, takes the date in YYYY-MM-DD form through its required `starting_at` parameter:

```text
https://api.anthropic.com/v1/organizations/usage_report/claude_code?starting_at=2025-09-08
```